After someone revoked an old key, a dog-grooming salon's booking assistant went silent, and its owner saw only "request failed." The developer wants separate alerts for a credential that no longer works and for a key that isn't allowed to use a resource.

The Claude API reports these as two statuses. A 401 `authentication_error` covers credential problems such as a malformed, revoked, or expired API key. A 403 `permission_error` means that the key lacks permission for the specified resource, which calls for a check of organization access and workspace settings in the Claude Console.

| SDK | 401 | 403 |
| --- | --- | --- |
| Java | `UnauthorizedException` | `PermissionDeniedException` |
| PHP | `AuthenticationException` | `PermissionDeniedException` |
| Ruby | `AuthenticationError` | `PermissionDeniedError` |

Java and PHP share the 403 name but differ on 401. The Java classes are in `com.anthropic.errors`, the PHP ones in `Anthropic\Core\Exceptions`, and the Ruby ones in `Anthropic::Errors`.